**What Claude Tag can see from a public channel**

Claude Tag gives Claude the full history of a public channel, and that includes messages posted before Claude was added. Claude can also use any tool that has been connected to that channel. The reach has a boundary: from a public channel, Claude cannot read anyone else's private channels or direct messages (DMs).